**I'm fairly new to Claude Code. When it runs shell commands for me, can I keep my API keys and cloud credentials out of the environment those commands see?**

You can, using an environment variable that arrived in Claude Code 2.1.83:

```bash
CLAUDE_CODE_SUBPROCESS_ENV_SCRUB=1
```

With the variable set to `1`, Claude Code strips Anthropic credentials and cloud provider credentials from the environments of its subprocesses, which are the other programs that it launches. Three kinds are covered: the Bash tool, hooks, and MCP stdio servers. So the scrubbing reaches beyond the shell commands you asked about and also applies to hooks and to MCP servers that use stdio.